Legal professionals who build with Claude were offered a community in which to show their work to peers and learn from one another, under a plan Anthropic made public on October 28, 2026 alongside its Claude for Legal artifacts. The announcement pointed interested people to a waitlist. Anthropic named this community the Legal Ambassadors Program.